Sometimes the browser embedded in Office cannot create `claude-chat-history`, the IndexedDB database where Claude for M365 normally saves conversations on the device. The add-in then turns to another database that matches the first in what it stores and in its scope of a single user, organization, and Office app. Conversations may afterward be found in either one. That second database is called `claude-chat-history-second`.